Tightening where fetchable links may come from takes a single setting on Claude Platform's web fetch tool. You might disable links from earlier search and fetch results, for example, while leaving user messages and client-side tool results at their default of `{"type": "all"}`. Tool results can also be limited to particular tools. The optional parameter for this is `url_sources`, available on `web_fetch_20250910`, `web_fetch_20260209`, `web_fetch_20260309` and `web_fetch_20260318`, with the keys `user_input`, `client_tool_results` and `server_tool_results`.

```json
{
  "type": "web_fetch_20250910",
  "name": "web_fetch",
  "url_sources": { "server_tool_results": { "type": "none" } }
}
```